By default a self-hosted Claude Managed Agents sandbox on Kubernetes reaches the public IPv4 internet and cluster DNS, and only the dispatcher may connect to it. Blocked outbound are 10/8, 172.16/12, 192.168/16, 100.64/10 and the link-local range where the cloud metadata server lives, plus, on `gke`, the public-address Service range of new GKE clusters (`gke.serviceCIDR`, default 34.118.224.0/20). Two policies produce this, `cma-sandbox-internet` for outbound traffic and `cma-sandbox-baseline` for DNS and inbound, and they are the entire allowance since the controller's managed policy is switched off. The `cma-sandboxes` Helm chart calls this `egress.mode: publicInternet`.